**Q: Which OAuth scope and endpoint get a join token for raw live streaming in Zoom?**

The scope is `Meeting_token:read:admin:live_streaming` for admin or `Meeting_token:read:live_streaming` for user. Once the OAuth app has requested one of them, it calls this REST endpoint:

```
GET /meetings/{meetingId}/jointoken/live_streaming
```

The app then hands the token to the Zoom Meeting SDK through the `app_privilege_token` join parameter. This OAuth app privilege token lets the app skip the step of asking the host for permission to do Raw Streaming, the method that accesses raw video and audio through live streaming permission. The procedure appears in the Windows raw video capture guide of the Zoom plugin in Anthropic's knowledge-work-plugins repository.